An incident-response tool at a payments startup opens a fresh Slack channel for each outage. Today an on-call engineer adds Claude by hand, and the developer wants the channel's Claude configuration to exist without waiting for that step.

The Claude Tag API (beta, available only to Claude Enterprise organizations) fits. A channel counts as set up when Claude Tag holds a settings record for it, and there are three routes to that state:

* A person sets the channel up in claude.ai.
* Claude is used there for the first time, which usually happens when someone adds Claude to the channel in Slack.
* Your code calls Set Up Slack Channel.

The third route suits the tool. Set Up Slack Channel requires Slack's own workspace ID and channel ID, so the tool passes both once Slack has created the outage channel.